**Q: My understanding is that one Entra registration can cover both the sign-in side and the API side for the Claude Office add-in. Is that right, or do I need two?**

A: That's right. The claude-for-msft-365-install plugin describes a single app as the simplest topology. That app acts as the client, meaning the add-in signs in as it, and also as the resource, meaning your backend validates tokens audienced to it. Split the roles across two apps if your policy requires that. To create the registration, open the Entra admin center at `https://entra.microsoft.com`, go to *App registrations*, choose *New registration*, and make the app single-tenant.